**Which model should the throwaway agent use when I test an MCP tunnel? I assumed I'd have to pick a special one.**

Leave the model field alone. For the MCP tunnels quickstart on Claude Platform (research preview), the test agent keeps whatever model the Claude Console has already filled in.

You build the agent while creating the session. Open the Sessions page at `platform.claude.com/sessions` and click **Create session**. In the **Agent** dropdown, choose **Create new agent** and type a name for it. With the name entered and the prefilled model unchanged, move on to **MCP servers**, where you select the tunnel that connects Claude to the quickstart's private sample server.